"Where does it say that?" is the usual follow-up from customers of an aquarium shop whose chat helper answers from an uploaded fish-care guide. The developer has been pleading in the prompt for quoted passages. The Claude Messages API has a field for this: on the `document` block that references a PDF or text file uploaded through the Files API, `"citations": {"enabled": true}` enables citations.

The same block accepts a `title` string and a `context` string that describes the document. All three fields are optional, and they sit beside `source` at the block's top level rather than inside it:

```json
{
  "type": "document",
  "source": {
    "type": "file",
    "file_id": "file_011CNha8iCJcU1wXNR6q4V8w"
  },
  "title": "Freshwater Care Guide",
  "context": "Care guide for the freshwater fish sold in the shop",
  "citations": { "enabled": true }
}
```

The `file_id` value is the `id` returned when the guide was uploaded.